**ContentBlockStop, MessageDelta and MessageStop**

ContentBlockStop, MessageDelta and MessageStop are the three closing event types in a Claude response stream, sent after the ContentBlockDelta events that carry the generated text. Each has its own meaning:

- ContentBlockStop: the current content block has been completed.
- MessageDelta: the current message is complete.
- MessageStop: there is no more information about the current message.

A content block is a part of a message containing text, tool use, or other content.